**My project's CLAUDE.md is getting long. Can I split it up and still have Claude Code read the other pieces when it starts?**

Yes. Claude Code 0.2.107, released on May 9, 2025, let CLAUDE.md files import other files. You add a line with `@` and the file's path to `./CLAUDE.md`, and that additional file is loaded on launch:

```markdown
@path/to/file.md
```

Move a chunk of content into its own Markdown file, reference it this way, and the main CLAUDE.md stays short. A related convenience came earlier: version 0.2.54, released on April 2, 2025, let users quickly add to Memory by starting a message with `#`.